**Q: Analytics API or Compliance API? I need to see individual events, like who created a Claude chat and when.**

Use the Compliance API. It returns per-event records for security, legal, and compliance teams. An `Activity` record from its Activity Feed carries a `type` such as `claude_chat_created`, a `created_at` timestamp, and an `actor` object that can identify the user.

Anthropic's analytics side consists of two APIs, the Claude Enterprise Analytics API and the Claude Code Analytics API. Both return aggregated usage and cost figures, meant for IT, FinOps, and platform teams. A question about how much the organization used or spent belongs to one of those two. A question about one specific event, like yours, belongs to the Compliance API.